**`failed to download skill` in the Modal demo**

`failed to download skill` is a log line written by the runner, `sandbox_runner.py`, in the Modal demo of the `anthropics/claude-quickstarts` repository. It appears under the default configuration, where skills are not downloaded. The cause is a credential mismatch: the skills API accepts only the environment key, and the demo deliberately keeps that key out of the Modal Sandbox. The runner logs the message and carries on with the session.